**Stopping runaway processes from filling the disk in Claude Code**

A runaway process that keeps writing output can use up a machine's disk space. Claude Code addressed that risk on March 17, 2026 by setting a threshold of 5GB of output, past which it kills the task. The safeguard applied to background bash tasks and was part of release 2.1.77.